**I thought `tool_options` only mattered for the tool runner. Do I need to redo them for plain `create` or `stream` calls?**

There is nothing to redo. In the Anthropic Ruby SDK, options declared with `tool_options` on an `Anthropic::BaseTool` subclass are sent whenever the tool is passed in `tools:`, whether the call is `create`, `stream` or the beta tool runner.

```ruby
class Calculator < Anthropic::BaseTool
  doc "i am a calculator and i am good at math"
  input_schema CalculatorInput
  tool_options strict: true, cache_control: {type: :ephemeral}
  # ...
end
```

With `CalculatorInput` as the tool's input schema class, `strict: true` guarantees tool calls that conform to that schema, and `cache_control: {type: :ephemeral}` puts a prompt-caching breakpoint after this tool.